**House rules for tool-using agents that rely on Claude API prompt caching**

Our agents resend a growing conversation on each call, and the cache, which has tools, system and messages tiers, serves whatever prefix is unchanged. Three rules protect it.

**Rule 1: a reminder, once sent, stays.** Injecting a nudge and deleting it on the next request alters history and loses the messages cache. Put the nudge in the user message as a text block following the `tool_result` blocks:

```json
{"type": "text", "text": "Reminder: summarize findings before calling another tool."}
```

Later requests keep that block exactly where it was, along with all earlier copies. This form needs no beta.

**Rule 2: thinking and effort belong to the route.** Do not compute `thinking` or top-level `effort` per request. Changing either one invalidates the messages cache every time. Some models render the thinking configuration ahead of tools and system, and on those the change invalidates the tools and system caches as well. Each route fixes its settings once.

**Rule 3: check the TTL split before reporting a surprise write.** `cache_creation_input_tokens` counts tokens written to the cache, and `usage.cache_creation` divides it by lifetime:

- `ephemeral_5m_input_tokens` for 5-minute entries
- `ephemeral_1h_input_tokens` for 1-hour entries

When a request already uses caching, server tools such as web search add a 5-minute write after their results on their own. No `cache_control` marker of ours sits at that position, and that is expected. An agent that ran a web search and shows 5-minute writes we never marked has not necessarily hit an invalidator.